"It might need to look something up" is too weak a reason to give a Claude Managed Agents agent the web. A job such as "read this changelog URL" is a specific need, met by `web_fetch` with `enabled: true`; locating pages would be met by `web_search`. Since the changelog's site is known beforehand, it is listed in the tool's `allowed_domains`. If the environment uses `limited` networking, the same site is added to `allowed_hosts`, where it also becomes accessible to the sandbox.